**Guarded and unguarded paths to the same file**

An access rule protects a file only on the paths where something checks the rule. Memory stores in self-hosted sandboxes for Claude Managed Agents (beta) illustrate the idea. A memory store is hosted by Anthropic, and the worker, which is the process serving a session, holds a working copy under `/mnt/memory/`.

Attach a store with `read_only` access and three guards apply. The worker's `write` and `edit` tools decline to write under the store's directory. The worker uploads nothing from it. The memory store endpoints reject writes made with the session's `secret`, the per-session credential (`Secret` in C# and Go).

Other paths carry no such guard. A command issued through the `bash` tool can modify the local copy, and so can a custom tool or MCP server served from the sandbox. The reason is general: tools act with whatever permissions the process has, and sandbox-served custom tools and MCP servers run with the worker's permissions. This is also why the process user should have least privilege and only the directories that tools require should be mounted.

A change made through an unguarded path lasts. Later tool calls read the modified file for as long as the worker serves the session, since the worker does not put the original back by itself. If the store receives a new version of that file during this period, the next sync replaces the local file with it.

Closing the unguarded paths takes two measures together: disable `bash` for that agent, and supply no custom tools or MCP servers that write to the sandbox's filesystem.